**Q: I like strict types. Can I model Claude Tag API `type` fields as closed enums and throw on anything unknown?**

Avoid throwing. In the Claude Tag API (beta, Claude Enterprise organizations only), these fields might gain values at any time:

- the `type` of a guest policy or a reply mode
- the `type` of a setting's source or a Bundle target
- the `type` of a credential's authentication or a domain entry's action
- an error's `error.details.error_code`

Have your parser accept a value it doesn't recognize as a plain string instead of failing on it. When the unfamiliar value is an `error_code`, decide how to handle the response from its HTTP status.